**Q: If I leave out the refresh block, or only rename a credential, are vault writes allowed from a limited sandbox?**

They are still restricted. In Claude Managed Agents (beta), these calls from a `limited` cloud sandbox return 403:

- creating or updating a vault
- creating an `mcp_oauth` or `static_bearer` credential, or updating its `auth`, without a `refresh` block
- creating an `environment_variable` credential or updating its `auth`
- other credential creates or updates, even a change to only `display_name` or `metadata`

None of these errors applies before December 14, 2026, when staged rollout begins. For a key from the session's organization, the 403 starts at a later date. Java and PHP spell the name field `displayName`; C# and Go use `DisplayName`, `Metadata`, `Auth` and `Refresh`.